One continuation request is not always enough to finish a long Claude API turn that uses Anthropic-run server tools, since the resumed turn can be paused a second time or more. Code for this case loops: it reads `stop_reason` after each call and exits when some other stop reason comes back. Like retry logic, the loop needs an upper limit on attempts. The value that keeps it going is `pause_turn`.